Marisol runs the backend for a tutoring app, and each of her customers has a user profile in the Claude API. One customer needs to get to the Verification Portal, and Marisol wants a link she can hand over to take that person there.

The Claude API's Create Action URL endpoint produces that link. It creates a link that sends the profile's end customer to the Verification Portal. The request is a POST, and the ID of the user profile goes in the path:

```
POST /v1/user_profiles/{user_profile_id}/action_urls
```

Marisol replaces `{user_profile_id}` with the ID of that customer's profile and sends the request. Because the path sits under one specific user profile, the resulting link is meant for the end customer of that profile.